**`speed: null` on a server-side fallback entry**

The meaning of `speed: null` on a Claude API server-side fallback entry (a model named to take over a refused request) depends on the beta version. With the `server-side-fallback-2026-07-01` beta, the attempt runs at standard speed. With `server-side-fallback-2026-06-01`, `null` counts as not set, so on a fast mode request the attempt runs fast where fast mode is available and has room, and standard otherwise.